The "answerable from memory" problem affects Claude evals that are meant to test retrieval or tool use but whose cases concern real, named entities. A model under test may already hold the answer in parametric memory, the knowledge it can recall without looking anything up. It can then pass without retrieving or calling anything, and the score no longer shows whether it did the intended work. The fix lies in the choice of subjects, which should be obscure or synthetic enough that recall alone cannot carry the case.